An attachment with `"kind":"html"` on a trace turn exposes a model-generated HTML file in the report of a `/claude-api hillclimb` eval of a Claude app. The runner first writes the file to disk under the variant directory, meaning the folder for that round's version of the app (here `v2`). It then records the turn that produced the file:

```json
{"role":"assistant","content":"...","attachments":[{"kind":"html","ref":"v2/out/case_3.html"}]}
```

The `ref` path is relative to the flow root, and the full viewer renders the file below that turn.